Fixing a model-related 404 (`not_found_error`) on the Claude API starts with the spelling: copy the ID exactly as the models documentation gives it, or use an alias such as `claude-opus-5-6`. If the ID is spelled correctly and the error persists, the model may be retired or unavailable to the organization. To see the models that the organization can actually use, send a request to `GET /v1/models`.